**Case study: Cognition and cache-aware rate limits**

Cognition is an applied AI lab and the maker of Devin, a collaborative AI teammate for engineering teams. Anthropic presented it as an early user of the token-saving updates to the Anthropic API that were announced on March 13, 2025.

Scott Wu, Cognition's co-founder and CEO, described two effects. His first statement concerned prompt caching itself: "Prompt caching allows us to provide more context about the codebase to get higher quality results while reducing cost and latency." Prompt caching is the API feature that keeps frequently accessed context, such as large documents, instructions or examples, available between calls so that it is not resent with every request. Anthropic's own figures in the March 2025 announcement were reductions of up to 90% in cost and up to 85% in latency for long prompts. Those numbers were Anthropic's general claim about caching and were not results reported by Cognition.

Wu's second statement concerned the new rate-limit rule: "With cache-aware ITPM limits, we are further optimizing our prompt caching usage to increase our throughput and get more out of our existing rate limits." ITPM stands for Input Tokens Per Minute. With the March 2025 change, tokens read from the prompt cache were left out of the ITPM count for Claude 3.7 Sonnet on the Anthropic API, so an existing limit could support more throughput. The separate limit on Output Tokens Per Minute (OTPM) remained the same.